**Glossary for teams summarizing legal documents with the Claude API**

**BLEU score.** A metric created for machine translation that can be adapted to summaries. It measures the precision of n-gram matches (matching runs of consecutive words) between Claude's summary and the reference summaries. A higher value signals similar phrases and terminology.

**Contextual embedding similarity.** A comparison of meaning. Both the generated summary and the reference are converted to vectors, called embeddings, and their similarity is computed, often as cosine similarity. A high result shows that Claude's summary carries the reference's semantic meaning and context even where the words differ.

**Human evaluation.** Quality review of generated summaries by legal experts. Its cost and time grow heavy at scale, so teams often apply it to a few summaries as a validation check ahead of production.

**LLM-based grading.** Scoring of summaries by a large language model such as Claude, guided by a rubric. The rubric can be tailored to the team's needs and might assess accuracy, completeness and coherence.

**Meta-summarization.** A chunking method for a long legal document, or a group of related documents handled at once, that surpasses Claude's context window. The text is divided into smaller, manageable chunks, each chunk is processed by itself, and the chunk summaries are combined into one summary of everything.

**Reference summary.** A summary written by an expert that serves as the comparison target for ROUGE, BLEU and embedding similarity.

**ROUGE score.** A measure of overlap between Claude's summary and an expert-created reference. Its primary focus is recall, which makes it useful for judging content coverage, whereas BLEU looks at precision.